Amara's nightly habit is a long Claude Code session in her terminal, with a stronger model reviewing the work before Claude calls it finished. She has a migration running past January 2027 and wants those reviews to continue.

The reviews come from the Claude Code advisor, a deprecated feature that turns off in January 2027. It can still be used after that date through an environment variable. Amara sets the variable to `1` and then restarts Claude Code:

```bash
export CLAUDE_CODE_ENABLE_DEPRECATED_ADVISOR=1
```

The variable requires Claude Code v2.1.353 or later, so she should update first if her install is older. The advisor's behavior, pricing, and availability may change, and Anthropic recommends choosing a single strong model with `/model` instead, because Claude Code has been optimized to run without the advisor.